**Q: I assumed the pptx skill in anthropics/skills makes Claude put an intro and a conclusion in every deck, even a tiny one. Right?**

No. The pptx skill, which holds Claude's instructions for PowerPoint files in Anthropic's anthropics/skills repository, advises matching the structure to the size of the deck. A short deck might not need an introduction and a conclusion at all, while a long one might need dividers between its topics.

Purpose shapes the deck too. Claude is told to build toward what the deck is for, and the skill lists five such purposes: a decision, consensus, a celebration, resolving a disagreement, or opening a discussion.